**I added a plugin to `enabledPlugins` in our repo, so teammates get it automatically when they pull, right? One of them sees "isn't installed here".**

Not automatically. Listing a plugin under `enabledPlugins` in a repository's `.claude/settings.json` doesn't install it. After the marketplace (the plugin catalog) is registered on a contributor's machine, each person runs the install in Claude Code's CLI:

```bash
claude plugin install <name>@<marketplace> --scope project
```

Your teammate's message is the expected symptom of skipping that step: until the command runs, the **Errors** tab in `/plugin` can show a line ending in `isn't installed here`.

There is one exception. If the plugin comes from a local `directory` or `file` marketplace that lists it with a relative-path `source`, contributors don't need to install it.